Claude Code was the prototyping environment for Outtake's Recon Agent, an autonomous cyber investigator. According to Anthropic's July 2026 article, the team had started with traditional agent frameworks. It quickly realized that the agent needed to write and run code, build tools on the fly, and interact with malicious domains. While prototyping in Claude Code, Outtake forged its core design principle: constrain the agent tightly at the orchestration level ("always do X, Y, Z when investigating a domain"), but leave it free to improvise whenever judgment is required.